**`computerUseEnabled` in Claude Duet for Mac**

`computerUseEnabled` belongs in a configuration profile for the preference domain `com.anthropic.aibo.macOS`, which manages Claude Duet for Mac. Setting it to `false` turns off computer use, the beta feature that lets Claude see, click, and type in apps a member allows. It doesn't turn off folders, the feature through which Claude searches and reads files in folders added in Settings > This Mac. The value counts only when the profile enforces it. The app reaches organizations on Team plans, and on Enterprise plans in the private beta.